**So I installed the missing QEMU packages and added myself to the kvm group, all with Claude Desktop still open, and Cowork is complaining exactly as before. Did the fixes not work?**

They may well have worked without the app noticing yet. On Linux, where it is in beta, the Claude desktop app checks the requirements for Cowork (its feature for longer agentic work) a single time, at launch. Each of your two fixes has its own follow-up step. After installing packages, restart the app so that it checks again. After joining the `kvm` group, log out and log back in. Since you made both changes, log out, log back in, and start the app fresh.